Reading a user's own account on the Gemini digital-asset exchange from Claude involves several tools. Balances go with `gemini_list_balances`, derivative positions with `gemini_list_derivative_positions`, orders with `gemini_list_orders` and `gemini_get_order_status`, and the user's trades with `gemini_list_trades`. A further tool, `gemini_auth_status`, sits next to them. This account access is read-only and is part of the Gemini MCP plugin.